At a logistics firm, Claude Code machines receive managed settings from more than one place. A systems administrator sets `allowModsToOverrideDenyRules` in one of them so that staff plugins may override deny rules, and finds that the rules still stand.

The option belongs to `sec-default`, the built-in mod that holds permission verdicts over the plugins a person installs. With several managed sources, the mod also holds what `administratorPolicy` holds, and it takes an option only where `administratorPolicy` says so as well. Setting the option in one other managed source is therefore not enough. He has to make `administratorPolicy` say it too, with the literal `true`.

One environment has a further condition. A Cowork cloud session sets the option aside in the settings that its organization serves.